Human decisions in the Code Modernization plugin leave traces in specific files. A count of flagged rules already judged by a person (confirmed, wrong, needs discussion) alongside those still open is found in `RULE_REVIEWS.json`, from the review stage. Whether the brief has been approved shows in the signature on the approval block of `MODERNIZATION_BRIEF.md`, the brief stage's artifact. Security work from the harden stage appears as `SECURITY_FINDINGS.md` together with `security_remediation.patch`. The `modernize-status` inventory covers all three stages.